**Q: Newbie question. If I add a system instruction at turn ten of a Claude chat, does the API save it somewhere on its end?**

No, nothing is stored server-side after the response. In the Messages API, a mid-conversation system message is an entry with `role` `"system"` that you append to the `messages` array of your request. That makes it a request-shape capability, a way of structuring what you send, and it goes through the standard inference path.

The feature is also eligible for zero data retention on `/v1/messages` requests with `role: "system"` messages. Treat that as a separate statement with its own condition, because the eligibility carries restrictions that apply to Covered Models.